A TypeScript developer at a logistics firm logs "helper done" whenever a delegated task ends. The line doesn't say which helper it was or where its conversation was recorded, and the generic callback input type doesn't expose those details.

In the Claude Agent SDK, the input to a `SubagentStop` hook (a callback that runs when a subagent finishes) carries `agent_id`, the subagent's ID, `agent_transcript_path`, its transcript path, and `stop_hook_active`. TypeScript code reaches these fields by casting to `SubagentStopHookInput`:

```typescript
import { HookCallback, SubagentStopHookInput } from "@anthropic-ai/claude-agent-sdk";

const subagentTracker: HookCallback = async (input, toolUseID, { signal }) => {
  const subInput = input as SubagentStopHookInput;
  console.log(`[SUBAGENT] Completed: ${subInput.agent_id}`);
  console.log(`  Transcript: ${subInput.agent_transcript_path}`);
  console.log(`  Stop hook active: ${subInput.stop_hook_active}`);
  return {};
};
```

Python hooks read the same names from `input_data`, as in `input_data['agent_transcript_path']`.